**Attestation statuses of manual controls**

In the Claude Compliance API security posture response, these four `status` values apply to manual controls:

| `status` | Meaning | `rating` | Security posture page |
| --- | --- | --- | --- |
| `attested_completed` | A Completed (`completed`) attestation is in effect. | `passed` | Passed |
| `attested_accepted_risk` | An Accepted risk (`accepted_risk`) attestation is in effect. | `passed` | Passed |
| `not_attested` | No attestation is in effect. | `not_attested` | Not attested |
| `attestation_not_enabled` | Nobody can attest to the control. | `not_attested` | Descriptive |

The last row is the one where the rating and the page label differ.